A freelance developer, Rasmus, wants a saved Claude Code prompt that works on whichever file he names at the moment, so he cannot hard-code a path into it.

Claude Code slash commands have an `@` syntax for file references, and it can be joined to a positional argument. Since `$1` stands for the first argument typed after the command, `@$1` is a reference to the file given in that argument. Two examples in the plugin-dev plugin's command-development skill (anthropics/claude-plugins-official) use it. The `/document` command contains:

```markdown
Generate comprehensive documentation for @$1
```

The `/compare-files` command takes two files:

```markdown
Compare @$1 with @$2
```

Their usage lines supply the paths:

```
> /document src/api/users.ts
> /compare-files src/old-api.ts src/new-api.ts
```

Rasmus can write his own command the same way and pass a different path on each run.